Line by line, a developer is translating a laundromat loyalty-points helper from Python to TypeScript. The nested loops that show Claude's output live convert easily. The last line does not, because the Python script ends with a method call and a literal translation would just rename it.

Both programs use the Claude SDK tool runner (beta), which runs tools automatically and, with streaming enabled, yields one stream per turn. The streaming pattern finishes differently in the two languages. After the outer loop, Python calls `runner.until_done()`:

```python
for message_stream in runner:
    for event in message_stream:
        print("event:", event)

print(runner.until_done())
```

TypeScript makes no such call at that point and awaits the runner object itself:

```typescript
for await (const messageStream of runner) {
  for await (const event of messageStream) {
    console.log("event:", event);
  }
}

console.log(await runner);
```

These snippets assume a runner created with `stream=True` in Python or `stream: true` in TypeScript.